# Code review: handling a response from the code execution tool (Python)

**Change under review.** A reporting script calls the Anthropic API through `chat`, a Python helper from the Claude Academy course Building with the Claude API. The script prints the first block of the response and exits.

```python
chat(
    messages,
    tools=[{"type": "code_execution_20250825", "name": "code_execution"}]
)
```

**Request: approved.** The entry in the `tools` list is the predefined schema for the code execution tool, matching the course: type `code_execution_20250825`, name `code_execution`.

**Comment 1: one block is not the whole answer.** When Claude uses this tool, the response holds several block types. Text blocks have Claude's analysis and explanations. Server tool use blocks have the actual code Claude decided to run. Code execution tool result blocks have whatever that code output. The script should walk through all of the blocks and treat each kind appropriately.

**Comment 2: do not assume a single run.** Claude can execute code more than once within one response, and across a conversation, building its analysis step by step. Every cycle contributes its code and its results. Those results are captured, and Claude interprets them for the final response, so an early block may reflect only part of the work.

**Comment 3: the chart is never retrieved.** A plot or report that Claude generates stays in the container until it is downloaded through the Files API. Collect file IDs from blocks with `type: "bash_code_execution_output"` and pass each one to the course's download helper:

```python
download_file("file_id_from_response")
```